**What `ENABLE_TOOL_SEARCH=auto` counts toward its threshold**

With the `ENABLE_TOOL_SEARCH` environment variable at `auto`, the Claude Agent SDK activates tool search when deferrable tool definitions reach 10% of the context window, and it measures them as one combined total. The total includes each MCP tool that isn't marked `alwaysLoad`, from any server, plus the built-in tools that load on demand. Core built-in tools such as Bash, Read, and Edit load upfront and aren't counted. A mod in one of your plugins can defer a tool or load it upfront, which changes the count.